Inside a Claude Console organization, which is for building with the Claude API, are members, service accounts, Developer API keys, and workspaces. The default workspace holds files, batches, and limits. Other workspaces hold those same things and have members as well. A Claude Enterprise organization, which is for using Claude apps such as claude.ai, has a different set of contents: members, chats, projects, and files.